**`anthropic.Anthropic()` and the minimal operator-paid call**

`anthropic.Anthropic()` builds the Python SDK client used for Linked billing (Claude Platform OAuth, beta). The shortest request that the operator pays for names the customer's user profile and sends neither a beta header nor `billing_policy`:

```python
import anthropic

client = anthropic.Anthropic()

message = client.messages.create(
    model="claude-opus-5-6",
    max_tokens=1024,
    messages=[{"role": "user", "content": "Hello, Claude"}],
    user_profile_id="uprof_01HV9Z",
)
```

An organization that Anthropic has limited to billing customers can't use this form. The Claude API refuses it with `linked_billing_required`.